**Q: I'd like Claude Code to look at my Sentry data. What are the steps to hook it up and log in?**

Sentry has a remote MCP (Model Context Protocol) server that you sign in to with OAuth, and setup takes two steps. First, add the server from your shell:

```bash
claude mcp add --transport http sentry https://mcp.sentry.dev/mcp
```

Second, open your list of servers at the Claude Code prompt:

```text
/mcp
```

Then follow the steps in your browser to log in. Skip the first step if you already added a server called `sentry`, because adding the same name at the same scope again fails with `MCP server sentry already exists in local config`.